The store from a `completed` dream is an ordinary memory store in the workspace, open to review through the Memory Stores API or the Claude Console. Dreams, a research-preview part of Claude Managed Agents, never delete or modify their inputs. The new store can be discarded by deleting or archiving it, or attached to a session in place of or alongside the input store. This Python SDK example attaches it, with `output_store_id` holding its ID:

```python
session = client.beta.sessions.create(
    agent=agent_id,
    environment_id=environment_id,
    resources=[
        {"type": "memory_store", "memory_store_id": output_store_id},
    ],
)
```